Regulatory requirements change often, and for that reason current requirements should always be confirmed against authoritative sources. Qualified legal professionals should also review any compliance assessment. Both warnings come from a skill in the legal plugin of the anthropics/knowledge-work-plugins repository, which describes itself as help for legal workflows and not as legal advice. That skill is `/compliance-check`, which reviews proposed actions, features, campaigns and initiatives.